Your back end has a limited window to use what it gets back from a pushed authorization request in the Sign in with Claude beta. After a successful `POST` to `https://auth.claude.com/v1/oauth/par`, the HTTP 201 reply contains a URN shaped like `urn:ietf:params:oauth:request_uri:EXAMPLE`, which remains valid for 600 seconds. The URN arrives in the JSON field `request_uri`, and the number 600 arrives in the reply's other field, `expires_in`.